A typo in a note she already posted is bothering Helga, a UX researcher reviewing a Claude Design design. She corrects the word, presses Return as she did when posting, and finds that the fix isn't saved.

Editing and posting use different keys. To save an edit to a comment that is already posted on a Claude Design design or a Claude Slides deck, the shortcut is Cmd+Return on a Mac or Ctrl+Enter on Windows. Return on its own doesn't save an edit. The mix-up is easy to make because a brand-new comment or a reply can be posted with either Return or Cmd+Return (Enter or Ctrl+Enter on Windows). Helga makes her correction again, presses Cmd+Return on her Mac, and the revised comment is saved.